**Troubleshooting an MCP Server: Symptoms and Fixes**

Most MCP integration bugs come from vague descriptions or loose schemas, according to the tool-design reference of the `build-mcp-server` skill in the `mcp-server-dev` plugin (GitHub repository anthropics/claude-plugins-official). Both kinds of text enter Claude's context directly and decide whether it selects the right tool with the right arguments, which is why the reference regards writing them as prompt engineering. Its advice maps onto several symptoms.

**Calls arrive with malformed arguments.** Tighten the parameter schema, since every constraint stated there removes one runtime failure:

| Parameter | Loose | Tight |
|---|---|---|
| ID | `z.string()` | `z.string().regex(/^usr_[a-z0-9]{12}$/)` |
| Limit | `z.number()` | `z.number().int().min(1).max(100).default(20)` |
| Choice | `z.string()` | `z.enum(["open", "closed", "all"])` |

**Claude cannot refer to something it just created.** Check whether the tool returns a bare success. A reply of "ok" after a create carries no identifier.

**Results are hard to parse or enormous.** The reference warns against returning raw HTML and against returning megabytes of unfiltered API response.

**A failure crashes the transport.** Replace the exception with an MCP tool error, which is a result with `isError: true` and a text message in `content`.

**A failure leaves Claude with nowhere to go.** Add enough detail to recover or to retry differently. The reference's sample message is `Item ${id} not found. Use search_items to find valid IDs.`, where the pointer to `search_items` supplies the next step.